To watch the model use Claude's browser toolset, begin with `run.py` or `run.ts`, which constructs the example driver, passes it to the tool runner and prints what the model says. To test the toolset without a model, use `exercise.py` or `exercise.ts`. To read how a driver subclasses the abstract browser toolset of the Anthropic SDK, open `cdp_browser.py` or `cdp-browser.ts`. These three Python/TypeScript pairs make up the Browser Toolset Quickstart in the anthropics/claude-quickstarts repository.